# Design note: how Claude for Government flags a likely mistake

Two Claude for Government releases, 2026.11.24.1 and 2026.12.02.1, added signals for administrators. They take three forms: warnings, a repeated prompt, and a status mark.

**Warnings on values.** Release 2026.12.02.1 added two checks to the **Config** page. One fires when a **Telemetry endpoint** ends in `/v1/logs`, `/v1/metrics`, or `/v1/traces`. The other fires when an **Allowed workspace folders** entry doesn't start with `~`, `/`, a drive letter, or a folder variable such as `%OneDrive%`. Neither check blocks anything: the value still saves, and values saved before the release show the warning too.

**A warning on capacity.** The same release made the **Group mappings** page warn when a group has more members than the chosen seat tier has free seats.

**A warning on time.** Release 2026.11.24.1 added a notice before a browser session ends in the Admin Console and account pages. Near the idle timeout it offers **Stay signed in**, and a person who does have to sign in again lands on the same page as before.

**A repeated prompt.** From release 2026.12.02.1, the **Connectors** card asks for the headers again when an administrator changes the server URL of a connector that uses **Header (shared secret)**.

**A status mark.** SCIM is the directory sync mechanism, and it uses tokens. Release 2026.11.24.1 added a **Needs replacing** mark on the **Identity and access** page for any SCIM token whose creator is no longer an active tenant administrator. That release also added emails to tenant administrators when directory sync changes the address of a tenant administrator or Primary Owner, or turns a tenant administrator's account off or on.